The reorder-policy skill of StockPilot, the example inventory agent in Anthropic's Code with Claude 2026 Workshop W5, opens its decision rules with the question "Do we reorder at all?" The test compares `on_hand`, the stock currently held for a SKU, with its `reorder_point`. A reorder happens if `on_hand < reorder_point`. If `on_hand ≥ reorder_point`, Claude is told to answer "no reorder needed" and stop there. In the skill's worked example, SKU-0057 has 38 units against a reorder point of 120, so it is reordered.